**Drafts that sound right and are quicker to review**

Reviewers of a Claude Cowork postmortem draft want it to read like the team's own work, and they want to know where to look first. The first need is met by placing an example the team likes in the working folder, where Claude picks up its structure and voice. For the second, the prompt gets one extra instruction: "flag anything you're not confident about."